By default, a Claude Managed Agents (beta) agent on the `multiagent_20261001` type can invent its own delegates in addition to using those on its roster (`subagents.predefined_agents`). Developers who want delegation confined to agents they listed can turn that off, provided the roster names one agent or more; an empty roster in that case draws a 400. The setting is `subagents.inline_agents`, which starts as `{"type": "enabled"}` and is restricted like this:

```text
subagents.inline_agents: {"type": "disabled"}
```

Amazon Bedrock accepts only the `coordinator` type, so the setting doesn't apply there.